**How session-bound application state disappeared**

A cart stored in a Model Context Protocol (MCP) session met a different fate depending on the connected client. Where each tool call got a fresh session, the cart vanished before the following call arrived. Where one session lasted from application launch, all conversations in that window shared the same cart until a restart erased it. Any client without session resumption also lost it at restart. SEP-2567, created 2026-03-11, describes these outcomes as the practical consequence of undefined session lifetime.